**Q: How do I get the history of what happened in a Managed Agents session? Which endpoint is that?**

Use List Events, which is part of the Claude Managed Agents beta API. It is a GET request on the session's `events` path:

```
GET /v1/sessions/{session_id}/events
```

The only path parameter is `session_id`, a string. On the Claude API the full URL is `https://api.anthropic.com/v1/sessions/$SESSION_ID/events`, with your session's ID in place of `$SESSION_ID`. The endpoint returns the session's events, such as `user.message`, `agent.message` and `agent.tool_use`, and sorts them chronologically by `processed_at` unless you pass `order=desc`. Claude Platform on AWS and Google Cloud (Anthropic managed) put different base URLs in front of the same path.